**The MCP prompt workflow**

The Model Context Protocol (MCP) prompt workflow has five steps for a Python server:

1. Write and evaluate a prompt that is relevant to the server's functionality.
2. Define the prompt in the MCP server with the `@mcp.prompt` decorator.
3. Clients can request the prompt at any time.
4. Arguments provided by the client become keyword arguments in the prompt function.
5. The function returns formatted messages ready for the AI model.